**Where's the DELETE endpoint for plugin marketplaces? I can't find it.**

There isn't one. Marketplaces are created, connected to a repository and deleted in claude.ai, so remove yours there. The Plugins API for Claude Enterprise organizations handles a narrower set of marketplace jobs. It reads marketplaces, through `GET /v1/organizations/plugin_marketplaces` and `GET /v1/organizations/plugin_marketplaces/{marketplace_id}`. It also sets an organization marketplace's default installation setting, through `POST /v1/organizations/plugin_marketplaces/{marketplace_id}`; that default is the value applied to plugins in the marketplace without their own organization-wide setting. The API can check marketplace content before you connect it, too. Reads accept the `read:plugins` scope, and setting the default needs `write:plugins`.